**Do I have to repeat the model and system prompt every time I open a Managed Agents session in Rust? My handler creates a fresh agent on each request and it feels wasteful.**

No. Agents in Claude Managed Agents are persistent, so you create one once and refer to it by ID. The session parameters in the Anthropic Rust SDK point at an existing agent and an existing environment:

```rust
use anthropic::types::beta::sessions::SessionCreateParams;

let params = SessionCreateParams::builder()
    .agent(&agent_id)
    .environment_id(&environment_id)
    .build();
```

Move agent and environment creation out of the request handler. The recommended route is to define them as version-controlled files synced with `ant apply`. If they must be created in code, do it during setup and store both IDs. Then pass `params` to the beta method `client.beta().sessions().create(params)`.